ASD-STE100 Simplified Technical English is the style that Anthropic's "Communicating clearly" system prompt text asks Claude Fable 5.2 to use for most of its report writing:

```text
Write mostly in the style of ASD-STE100 Simplified Technical English: short sentences, one idea per sentence, active voice, and consistently using the same word for the same thing.
```

Alongside that, the text calls for plain words in full sentences and rules out terms or abbreviations the model coined while working. It assigns connected ideas to flowing paragraphs and reserves bullets for lists whose items are separate.